Someone who works with Claude in Claude for Government but has no administrative duties holds the role called User. That person administers nothing, so handing out seats or changing the organization's settings is outside their access. The label appears in the Role field of the Account tab, and anyone who believes it is wrong should raise it with their organization's owner.